Describing a feature you want in a Claude Code session is enough to have Claude write the plugin for it, and writing the code yourself teaches you how that code works. Installing an existing plugin is a second route. The third needs neither step, because features like `/diff` are already built into Claude Code this way. All three routes lead to a mod, Claude Code's name for a plugin made of JavaScript or TypeScript event handlers.